# Troubleshooting the egress gateway in self-hosted Claude Managed Agents

The egress gateway (`cma-egress`) is the proxy that carries sandbox traffic to the internet and replaces credential placeholders with real secrets. Once it is on, sandboxes have no other route to the internet. Each entry below starts from a symptom.

**Creating an environment variable credential returns `400`.** This error comes from your self-hosted server, which enforces its own rules for these credentials. The error names the field that broke a rule, so correct that field and send the request again.

**A command in the sandbox gets `403`.** The gateway answers this way when the request targets a host outside your list. Compare the hostname with the server's `egress.allowed_hostnames` setting, which takes exact public hostnames and no wildcards.

**All requests get `503` on Kubernetes.** The likely cause is a cluster network that rewrites pod addresses. The `--masquerade-all` option of kube-proxy is one example. A pod's address is how the gateway distinguishes one sandbox from another, so the address has to arrive unmodified.

**Maven or Gradle reaches nothing.** Sandboxes locate the gateway through `HTTPS_PROXY` and related variables. These Java tools don't read those variables, so they can't reach any host while the gateway is on.

**The sandbox-side Helm upgrade stops on a conflict over `.spec.replicas`.** This can happen on Kubernetes when you apply the gateway settings in `cma-values.yaml`. Set the dispatcher to one replica, then repeat the upgrade:

```bash
kubectl -n cma scale deployment cma-dispatcher --replicas=1
helm upgrade cma kubernetes/chart --namespace cma -f cma-values.yaml --wait
```